**Avoiding advice that stops mid-thought**

To get shorter guidance without the risk of a cut in the middle of a thought, ask for brevity in the prompt, either alone or alongside a cap. A request like "(Advisor: please keep your guidance under 80 words...)" nudges the advisor model but guarantees nothing. When a latency target or cost limit must hold for each consult by the executor model, the right control is the hard ceiling: `max_tokens` on the definition of the advisor tool, type `advisor_20260301`, in beta on the Claude Messages API.